# Five misconceptions about `strict: true` on Claude tools

Strict tool use is the Claude API feature that makes tool inputs conform to a tool's JSON Schema. Several wrong assumptions about it are easy to form.

**"Every property must be required."** A strict schema can omit a property from `required`. A `get_weather` tool with `location` and `unit` properties can require `location` alone, and a validated call from claude-opus-5-6 can then be `{"location": "San Francisco, CA"}`, with no `unit` field at all.

**"Any JSON Schema will do."** The `input_schema` is written in standard JSON Schema format, yet limitations apply. Only a subset of JSON Schema is supported for strict tools.

**"The flag can go on any entry in the tools list."** The computer use toolset entry `computer_toolset_20260801` and the browser use toolset entry `browser_toolset_20260801` do not accept it. A request that sets `strict: true` on either of them is rejected.

**"Only the arguments are covered."** The tool name is covered too. When the stop reason is `tool_use`, the `name` in the `tool_use` block is always valid: it comes from the tools that the request provided or from server tools.

**"Strict mode stores the conversation."** Prompts and Claude's outputs are not stored. The grammar pipeline behind strict tool use caches only the JSON schema, for up to 24 hours since it was last used. Zero data retention (ZDR) eligibility is qualified, with restrictions that apply to Covered Models.